Amara is a technical writer at a payments company whose Redocly site already shows one API. An older product team has now handed her a WSDL file for its SOAP service and asked that it appear as reference documentation, with its own address, a spot in the navigation and code samples.

The skill for this job in the Redocly plugin for Claude is `redocly-api-docs`, used when adding or changing API reference docs in a Redocly project. It covers rendering an OpenAPI, AsyncAPI, GraphQL or SOAP (WSDL) description, so her file is one of the listed types. It also covers the rendered description's URL, its place in the sidebar or navbar, and code samples, which are the three things the team requested. A later change to the reference Amara already has falls under the same skill.